Reviewing a draft key policy from a wind-farm operator, a developer at a maintenance-log vendor sees that the operator copied Anthropic's AWS KMS guide word for word and limited the key to particular workspaces.

A key that a customer creates for Enterprise Frontier Safeguards (EFS), in beta on Claude Platform, departs from that guide in two ways. The key must not be limited to specific workspaces, and the guide's `StringEquals` block is replaced with this one:

```json
"StringEquals": {
  "kms:EncryptionContext:anthropic:org_uuid": ["<ORGANIZATION_UUID>"],
  "kms:EncryptionContext:anthropic:user_profile_id": ["<USER_PROFILE_ID>"]
}
```

`<ORGANIZATION_UUID>` becomes the UUID of the vendor's organization that carries customer traffic, without `org_`. `<USER_PROFILE_ID>` becomes the operator's user profile ID. The operator then sends the key's ARN back to the vendor.